Two teams each want an agent built on Claude, with the agent loop, tool execution, and runtime provided for them. The first team wants the agent running inside a process that it operates itself, so it builds with the Claude Agent SDK. The second team would rather have the agent run in Anthropic's managed infrastructure, and Claude Managed Agents is the product for that. Neither team has to send each Claude API request and handle each response on its own, as it would with a client SDK.